Every HTTPS certificate at a regional brewery is signed by the IT team's own certificate authority, including the one on its identity server. A developer wiring a tasting-notes generator to the Claude API considers buying a public certificate just so Anthropic can fetch the server's signing keys.

Workload Identity Federation (WIF) has an option for issuers that serve TLS from a private CA: the optional `ca_cert_pem` string, set when registering the federation issuer. Both modes in which Anthropic fetches the key set (JWKS) over the network accept it, namely `discovery` and `explicit_url`:

```json
{ "type": "explicit_url", "url": "https://...", "ca_cert_pem": "..." }
```

With `discovery`, the developer adds the same field next to `"type": "discovery"`. The third mode, `inline`, involves no outbound request from Anthropic, since the keys are supplied directly.